**Troubleshooting: a Claude API request returns a 400 error and includes `temperature`, `top_p` or `top_k`**

*Symptom.* A request to the Claude API comes back with HTTP status 400. The request body sets one or more of the parameters `temperature`, `top_p` and `top_k`.

*Cause.* These three parameters are subject to an API parameter deprecation. Anthropic deprecates request parameters from time to time, when they no longer apply to current models, much as it deprecates models themselves. Which rule triggered the error depends on the API version and the model.

*Check 1: the API version.* If the request uses API version `2026-10-21`, the three parameters have been removed. Including any one of them produces the 400, and changing the model does not help, because removal by an API version covers every model.

*Check 2: the model and the value.* If the request uses a version older than `2026-10-21`, the error needs two conditions together. The parameter must be set to a non-default value, and the model must be a Claude 4.7 or later model or Claude Mythos Preview.

*Fix.* Delete `temperature`, `top_p` and `top_k` from the request. No other parameter is recommended in their place. Anthropic's recommended replacement is to leave them out and guide the model's behavior through prompting, so write the behavior you wanted into the prompt itself.

*A fix to avoid.* Moving back to an earlier API version while keeping a non-default `top_p` still yields a 400 on Claude 4.7 and later models and on Claude Mythos Preview.